**Finding the screen for deleting many Claude conversations**

Clearing out a batch of chats in the Claude app starts with reaching the right list. Moving the pointer over the left edge area of the window brings up a "View all" choice, and selecting it leads to the list where multiple conversations can be marked and deleted at once. That list is called Recents.